A Management Team table is prohibited in S&P Global's Investment Banking / M&A tear sheet. The tear-sheet skill in the GitHub repository anthropics/financial-services gives two reasons in its IB/M&A reference. First, no S&P Global tool returns executive data, a point for which it cites Data Integrity Rule 10. Second, management names taken from a model's training data will be stale. The instruction is set in bold: "Do not include a Management Team table."